**Two steps around configuring an MCP server for testing**

Saving the configuration file is not the final step when trying out a Model Context Protocol (MCP) server: after `claude_desktop_config.json` is saved, the host application has to be restarted. Before any editing begins, that application should also be installed or brought up to its newest release from https://claude.ai/download. The host that both steps apply to is Claude for Desktop.